An agent named Yuki is between showings when she remembers that a purchase agreement still needs her clients' signatures. Another file is waiting for review, and a third should be tied to the step it belongs to. She wants to learn whether Claude can be connected to tools for this paperwork.

The listing for BoldTrail BackOffice, a plugin in the Claude marketplace, says it can be used to send documents for e-signature through the connected BoldTrail BackOffice integration. Its document and e-signature tools include these four:

```
create_signature_package
convert_document_to_signature_package
approve_review_document
assign_document_to_transaction_task
```

The first two concern signature packages, one named for creating a package and the other for converting a document into one. The name `approve_review_document` matches Yuki's file under review, and `assign_document_to_transaction_task` matches the one that belongs with a task.